Raj, a startup CEO, opens the 14-slide presentation Claude Cowork built for him and realizes it is more than his board slot will hold. He starts deleting slides himself and the story begins to fall apart.

The first deck from Claude Cowork is a draft to direct with follow-up prompts, and tightening it is one of them. Cutting is easier when the data appendix can absorb the detail. Raj can send:

```
Cut the deck to ten slides without losing the argument. Fold the engineering velocity detail into the appendix, merge the churn slides, and keep the revenue reconciliation slide intact. Update the speaker notes to match.
```

The prompt sets a target length, says what to move, merge and protect, and asks for notes that fit the shorter deck. Raj does this before he rehearses.